A GREEN, YELLOW or RED rating with one sentence of explanation summarizes the trademark triage near the top of the memo, after a disclaimer that finding "no obvious conflicts" does not make the mark clear. Ahead of both come a work-product header, drawn from the `## Outputs` part of `~/.claude/plugins/config/claude-for-legal/ip-legal/CLAUDE.md`, and the title "Trademark Clearance — First Pass (NOT AN OPINION)". This opening belongs to the output format of `/ip-legal:clearance`, a skill in the IP Counsel plugin of Anthropic's claude-for-legal GitHub repository.